Letting Claude change an app's code from Slack while only consulting the documentation repository doesn't require two separate grants. One Claude Tag Bundle handles it: `acme/api` goes on its write access list, which also permits reading, and `acme/docs` goes on its read-only list. The two lists can't overlap. Claude then has that mix of access anywhere in Slack where you attach the Bundle. Claude Enterprise organizations can also manage these lists through the Claude Tag API, which is in beta.